`401 Unauthorized` and `Invalid API key` are authentication errors that Claude in Microsoft Foundry can return. For an application that authenticates with an API key, the remedy is to verify that the key being sent is correct. The Foundry portal shows the key: go to **Build** > **Models**, select the deployment, and open its **Details** tab.